# How a work item leaves the queue in a self-hosted environment

The Claude API, in beta, can run sessions in self-hosted sandbox environments. The unit that coordinates this is the work item, represented by the `BetaSelfHostedWork` object. Two events put a work item on the queue: a session is created, or a session that has been dormant for a long time receives new messages. An environment worker polls for these items and executes them in a self-hosted sandbox.

Each work item reports its position in a `state` field, which takes one of five values:

- `"queued"`
- `"starting"`
- `"active"`
- `"stopping"`
- `"stopped"`

The Acknowledge Work endpoint handles the step between the first two values. Acknowledging a work item confirms that it was received, changes its state from `queued` to `starting`, and removes it from the queue. After a successful acknowledgement the item is no longer waiting among the queued work.

Most developers never send this request themselves. The SDKs and the CLI include a pre-built environment worker, and that worker calls Acknowledge Work and the other environment work endpoints automatically while it orchestrates sessions with self-hosted sandbox environments. The endpoints are described for reference, and invoking them directly is not required. A team that runs the pre-built worker still benefits from knowing the vocabulary: an item in `queued` is waiting, and an item in `starting` has been acknowledged and taken off the queue.